**Q: Some of the `allowRead` paths in my repo's Claude Code settings seem to have no effect in the sandbox. Which ones get skipped?**

This happens on Claude Code v2.1.285 or later when managed settings set `sandbox.enabled` to `true` and either `sandbox.network.allowManagedDomainsOnly` is `true` or `sandbox.allowUnsandboxedCommands` is `false`. For sandboxed commands, Claude Code then ignores three kinds of `allowRead` entry from the repository's `.claude/settings.json` and `.claude/settings.local.json`:

- Network paths
- Paths containing a wildcard, other than a trailing `/**`
- Paths at or under a path that is denied in managed settings, in `--settings` or in user settings

If the repository needs an ignored entry, it belongs in managed settings.